**Can I pair batch results with my inputs by position?**

*I submitted my Claude Message Batch in a known order, so my PHP code treats the first result as the answer to the first request, and so on. That's safe, right?*

No, results from a Message Batch can arrive in any order. Match them using the identifier you assigned to each request, which the Claude API PHP SDK exposes on a result entry as the property `customID`. Indexing by that value removes any dependence on position:

```php
$byId = [];
foreach ($client->messages->batches->resultsStream($batch->id) as $entry) {
    $byId[$entry->customID] = $entry->result;
}
```

With that map, `$byId['req-1']` holds the result for the request you created with `'customID' => 'req-1'`, wherever it appeared in the stream.